A bookstore sells in person through Square and online through PayPal. When the owner checks QuickBooks deposits against PayPal alone, many seem unexplained, and he fears money has come in from nowhere.

For businesses with several payment processors, the settlements reference in the month-end-prep skill of Anthropic's Small Business plugin sets an order of work. The reconciliation logic runs independently for each processor, and the resulting flags are aggregated afterward. The reason is that a QuickBooks deposit that doesn't match PayPal may legitimately be a Square payout. Such a deposit should not be flagged until all connected processors have been checked. For the bookstore, the PayPal pass and the Square pass each run on their own, and only deposits that match neither are flagged UNMATCHED_DEPOSIT, the label for a QuickBooks deposit with no processor record.